**A Foundry team that never chose a model**

Tomás administers Microsoft Foundry for a logistics company. His developers run Claude Code against it without ever picking a model, and he has deployed only an older Sonnet. Before approving an update, he wants to know whether his deployments still match what Claude Code will ask for.

They may not. Claude Code 2.1.332 (November 25, 2026) changed the default model on Microsoft Foundry to Sonnet 5.5. The default is the model that a session uses when none was chosen. Tomás has two ways to match it:

- Deploy `claude-sonnet-5-5` on Foundry.
- Set `ANTHROPIC_DEFAULT_SONNET_MODEL` to a model that he has already deployed.

The first gives developers the new default, Sonnet 5.5. The second points Claude Code at a deployment that exists today, which suits him if the new one isn't ready yet.